Before taking an action in Bolta that is public, approved, turned down or final, Claude is told to put the question to the user. This rule is delivered as a skill inside a plugin from the Claude plugin marketplace on claude.com. The plugin is "Bolta for Social Media checks", and the skill that carries the ask-first instruction, shown in the listing's "What's included" part, is named bolta-checks.